Memory in the Claude app focuses on learning a user's professional context and work patterns. According to Anthropic's September 11, 2025 announcement, it remembers a team's processes, client needs, project details and priorities. Anthropic gives three examples: sales teams keep client context across deals, product teams maintain specifications across sprints, and executives track initiatives without constantly rebuilding context.